**Q: A colleague says our Bedrock-backed Claude Code self-hosted runners should have `--confine-repo-settings enforce`. Should I just flip it on tonight?**

Your colleague is right about the end state, but get there in two steps. Runners that send model requests to Amazon Bedrock or Google Cloud's Agent Platform should be started with `--confine-repo-settings enforce`. In that mode, the runner refuses sessions on repositories whose committed settings it flags, so switching without preparation can block sessions on those repositories.

Run in `warn` mode first, which is the default. Read what it logs, clear those items, and then start the runners with `enforce`. Self-hosted environments, which run Claude Code cloud sessions on your infrastructure, are in public beta on Team and Enterprise plans.